Ms. Tran, a department head, is deciding whether her teachers should try turning textbook pages into leveled lessons with Claude. Her question is practical: what lands in a teacher's hands at the end, and how would anyone know what was altered?

When Claude Opus 5.5 in Claude Cowork adapts a page this way, it reads the text, diagram and sidebar and builds what the prompt describes. For a request covering a deck, three reading levels and an exit ticket (a short worksheet checking the standard), the teacher receives the slide deck, each reading handout as its own .docx file, and the exit ticket. Every piece is mapped to the standard the teacher named.

A short note comes with the files. It lists the vocabulary simplified at each level and anything from the page that didn't fit.